When an integration needs a list of shared line appearances from Zoom Phone, the granular OAuth scope is `phone:read:list_shared_line_appearances:admin` or `phone:read:list_shared_line_appearances:master`. Both are read scopes. The Zoom plugin for Claude, located at `partner-built/zoom-plugin` in anthropics/knowledge-work-plugins, lists them in `granular-scopes.md` for the endpoint titled "List shared line appearances".